`Get*` and `List*` work as read-only wildcards on Claude Platform on AWS because its IAM actions are named in the AWS `VerbNoun` style, with disciplined use of the verb. Read-only here does not mean metadata-only. `GetFile` authorizes downloading file bytes, `GetSkill` authorizes downloading skill bytes, `GetBatchInference` covers batch results, and `GetSession` covers a session's event stream, which is its conversation history.